**Q:** A teammate says Claude's adaptive thinking is only for the newest Opus. We run `claude-haiku-5-5` and `claude-sonnet-4-6`. Are we out of luck?

**A:** Both of your models support it. Adaptive thinking, where Claude decides per request whether and how long to think, is a stable feature and reaches well beyond one Opus model. The supported model IDs are:

- **Fable:** `claude-fable-5-2`, `claude-fable-5-1`, `claude-fable-5`
- **Mythos:** `claude-mythos-5-2`, `claude-mythos-5-1`, `claude-mythos-5`, `claude-mythos-preview`
- **Opus:** `claude-opus-5-6`, `claude-opus-5-5`, `claude-opus-5`, `claude-opus-4-8`, `claude-opus-4-7`, `claude-opus-4-6`
- **Sonnet:** `claude-sonnet-5-6`, `claude-sonnet-5-5`, `claude-sonnet-5`, `claude-sonnet-4-6`
- **Haiku:** `claude-haiku-5-5`

That makes 18 models, and the oldest version numbers on the list are Claude Opus 4.6 and Claude Sonnet 4.6.